**Since our offering is non-promptable, eligibility checks simply don't apply to us, right?**

That overstates it. For a non-promptable offering, one where your product reliably limits Claude's instructions, its output, or both, who must be eligible depends on what you offer and where.

- **Enterprise Frontier Safeguards (EFS) on Claude Platform:** You can serve all of the offering's end customers (your own customers). The ones who store their own safety data and review their own Safety Cases do have to be eligible.
- **Zero data retention (ZDR):** Ask your Anthropic account team how the eligibility check applies.
- **EFS on a cloud platform, including Claude Platform on AWS:** Start with the requirements for each kind of offering.